`active`, as a value of `programs.efs.status` on a Claude Platform user profile (`Programs.Efs.Status` in C# and Go), means that Anthropic approved the customer for Enterprise Frontier Safeguards (EFS). A second condition remains after that. The platform continues onboarding once two features, `storage` and `human_review_exemption`, are `active` as well. When either feature stays `inactive`, the platform troubleshoots that feature before it continues, even though the customer is approved.